**A dry run that exposes edited history before adopting Claude Fable 5.2**

Does your application rewrite earlier turns, the system prompt or the tool list during a conversation? On Claude Fable 5.2 such edits invalidate the thinking blocks that follow them. Teams whose own code builds `messages` can surface the edits by having the API drop affected blocks during a trial session on `claude-fable-5-2` and recording what was dropped. The record is `input_transformations`, and the entries to fix are those marked `prefix_binding_mismatch`. The trial needs the beta header `thinking-binding-controls-2026-08-01` together with:

```text
prefix_mismatch_behavior: "drop_block"
```